**Q: We gave one group a different set of managed MCP servers in Claude Desktop and reordered our groups. Where in the compliance feed would that appear?**

Both changes appear in `local_execution_settings_changed`, an optional string array on the `claude_desktop_deployment_configuration_updated` activity returned by the Compliance API's `GET /v1/compliance/activities`. A change to which managed MCP servers a group's members are given is listed as `group_settings["<group id>"].mcp.managedServers`. A change to the groups' priority order is listed as `group_settings.entries`. The activity is recorded when an administrator creates or replaces the organization's Claude Desktop deployment configuration, and the array names paths only, so the server list and the new order are not in it.